The `/pre-meeting` skill in Anthropic's Claude for Financial Advisors plugin covers what follows when an advisor picks a saved portfolio for analytics. Claude reads it by its id first, then analyzes its holdings exactly as they stand, without re-keying today's positions, which would overwrite the artifact. It cites the analytics to that portfolio and its date and names it in the prep document's Portfolio Review. The "figures computed on" note names every account and position the saved portfolio leaves out, including positions excluded when it was built, so that it adds up to the household total. The stress test carries the same caveat.